The backend of a museum's visitor app needs two new pieces. The first is a gallery guide, where the developer wants to decide personally what happens after every model reply. The second is a job that works through thousands of exhibit descriptions unattended and reports back when finished.

Anthropic offers two ways to build with Claude, and each piece maps to one of them. The Messages API gives direct model prompting access. It is best for custom agent loops and fine-grained control, which suits the gallery guide. Claude Managed Agents is a pre-built, configurable agent harness that runs in managed infrastructure. It is best for long-running tasks and asynchronous work, which describes the exhibit job.

Claude Managed Agents is in beta. Raw HTTP requests to its endpoints send the header `anthropic-beta: managed-agents-2026-04-01`.